**`sideload-addin.sh` and `sideload-addin.ps1`**

These two helper scripts in Anthropic's claude-for-msft-365-install plugin sideload a Claude Office add-in manifest, meaning they make Office load a local manifest file. The `.sh` script is for macOS and the `.ps1` script is for Windows. Each takes the manifest path, reads the add-in's `<Id>` from it, and installs it through direct file or registry writes. Neither uses `office-addin-dev-settings`.

```bash
# macOS
./scripts/sideload-addin.sh ~/path/to/manifest.xml
```

```powershell
# Windows
.\scripts\sideload-addin.ps1 C:\path\to\manifest.xml
```